**Federation issuer scope for inline JWKS on Kubernetes**

A federation issuer with `"type": "inline"` in its `jwks` setting stores a cluster's pasted keys, and Anthropic only compares its `issuer_url` with the token's `iss` claim without contacting it. Under Workload Identity Federation (WIF) for the Claude API, such an issuer should cover one Kubernetes cluster. If several clusters report the same issuer URL, each cluster's JWKS is registered as a separate federation issuer, and that cluster's rules are bound to that issuer only.